A systems administrator at a port authority has registered Claude for Government as an application in the agency's identity provider. The first pilot user, a harbor scheduler, signs in at the provider and comes back to a page titled **Email address missing**. The scheduler is sure he typed his address correctly.

The page isn't about what he typed. It means that the identity provider didn't send an email address to Claude for Government, which routes people to a tenant by the domain of their email address.

There are two fixes. The administrator can add an email attribute or claim, the field that carries the address, in the identity provider. Alternatively, a tenant administrator can name the email attribute or claim under **Attribute mapping** on the Identity and access page.